You can't read back the effort, task budget or `thinking` that a fallback model ended up using, since `usage.speed` is the one resolved value a Claude API response shows. You can work them out instead. The model's default is the last resort, used without an error. Ahead of it comes the request's value when the model supports it, and ahead of that the entry's own. Invalid values aren't forgiven: an entry asking for `speed: "fast"` on a model lacking fast mode gets a 400. This order for `thinking`, `speed`, `output_config.task_budget` and `output_config.effort` belongs to the `server-side-fallback-2026-07-01` beta.